Seeing a summary of how Claude Opus 5.6 worked through a multiplication takes an explicit request, because Opus 4.7+, Sonnet 5+, Fable 5/5.1/5.2 and Mythos 5/5.1/5.2 omit thinking text by default and leave it empty. The C# call below, made with the Anthropic C# SDK, asks for it:

```csharp
await client.Messages.Create(new MessageCreateParams
{
    Model = "claude-opus-5-6",
    MaxTokens = 16000,
    Thinking = new ThinkingConfigAdaptive { Display = Display.Summarized },
    Messages =
    [
        new UserMessageParam { Content = "Solve: 27 * 453" },
    ],
});
```

`ThinkingConfigAdaptive` selects adaptive thinking, and the opt-in itself is `Display.Summarized`.